Five dollars was the ceiling that a board-game rules wiki put on its cleanup session, yet the final spend landed slightly above it. The developer suspects the cap was ignored by the background job.

It wasn't. The job is a workflow run, the execution of an agent-written program that runs many agents, from dynamic workflows in Claude Managed Agents (beta, header `managed-agents-2026-04-01`). Every model request from a run counts toward the budget of its session, whose amount is given in cents, so "500" means $5. When the session reaches that budget, all of its open runs pause.

The overshoot comes from work already in flight. Each thread finishes the model request it had begun, so a run can pass the budget by one request per working thread. With 30 threads busy, up to 30 requests can complete past the line, so set the budget with that margin in mind.